A staff scientist has rated how likely each of his project's assumptions is to hold, but the numbers came from instinct. He wants published evidence to check them against.

Phase 7 of the risk assessment skill in Anthropic's Bio-Research plugin, Literature Validation, tells Claude to search PubMed to help calibrate risk assessments. It names four things to look for. Precedents show whether anyone has done something similar, which reduces technical risk. Biological evidence is what's known about the system, which informs biological risk. Technical benchmarks show how well the methods work in practice. Adjacent successes are related problems that others have solved.

The phase also lists questions for Claude to ask him: what specific searches would help calibrate risk, whether particular papers informed the assumptions, and whether there are technical benchmarks to look up.